**Wrappers that build Models parameters need a review**

Code that assembles the parameters of a Claude model listing or retrieval as a typed object loses one member when it moves to the SDKs for API version `2026-10-21`. There is no longer a place for `betas` on the non-beta types, since beta headers now travel through the beta Models methods. Search Ruby code for `Anthropic::ModelListParams` and `Anthropic::ModelRetrieveParams`, and PHP code for `Anthropic\Models\ModelListParams` and `Anthropic\Models\ModelRetrieveParams`. In TypeScript the affected names are `Anthropic.ModelListParams` and `Anthropic.ModelRetrieveParams`, and in Python it is `anthropic.types.ModelListParams`.